**Our deploy tool isn't Argo CD. Does the auto-sync warning still apply?**

*A different tool manages our self-hosted Claude Managed Agents deployment on Kubernetes and syncs it automatically. We're about to swap in a restored database.*

Yes. Argo CD is only an example of a tool that manages a deployment. Automated sync in such a tool can undo the changes you make by hand and restart components you stopped, and the swap requires the dispatcher, sandbox pods and servers to be stopped. Disable automated sync before you begin.

Two conditions must hold before you enable it again: everything is running once more, and the tool's source matches what you deployed. Finishing the database renames is not enough on its own.